The Meeting SDK webinars reference in the Zoom plugin for Claude (from Anthropic's knowledge-work-plugins repository) compares Zoom meetings and webinars by size and by role. It gives a meeting a maximum of 100-1000 participants, who act as host, co-host or participant. For a webinar it lists a maximum of 500-50,000 participants, and the roles are host, panelist and attendee.